**Response shape of List Compliance Role Permissions**

List Compliance Role Permissions, in the Claude Compliance API, has an example 200 response made of three top-level fields. `data` is an array of permission objects. `has_more` is a boolean, which is `true` in the example. `next_page` is a token given as a string.

```json
{
  "data": [
    {
      "action": "claude_code",
      "resource_id": "a1b2c3d4-e5f6-4789-a012-3456789abcde",
      "resource_type": "organization"
    }
  ],
  "has_more": true,
  "next_page": "cGFnZV90b2tlbl9leGFtcGxlXzE3MzQ1Njc4OTA="
}
```